To show how a stock reacted to each earnings report, the report template of the S&P Global plugin's earnings-preview-beta skill draws dashed vertical lines over a chart of daily closes. Color follows the first character of the `move` string in each `{ date, label, move }` entry: a leading '-' gives red, and anything else gives green. Labels sit at 'start' for even indexes and 'end' for odd ones.

```js
const isNeg = ed.move.startsWith('-');
borderColor: isNeg ? '#c0392b' : '#0d7a3e',
position: i % 2 === 0 ? 'start' : 'end',
```

These three lines are excerpts from the helper `createAnnotatedPriceChart(canvasId, labels, prices, earningsDates, ticker)`.